**My batch script calls Claude in bursts with long pauses between them, always with the same instructions. I assumed `ephemeral` had no lifetime setting. Can I choose one?**

You can request a 1-hour TTL (time to live) for the prompt cache. The type stays `ephemeral`; you add a `ttl` key with the value `'1h'` next to it. In the Anthropic PHP SDK, set this on the block you are caching:

```php
$message = $client->messages->create(
    model: 'claude-opus-5-6',
    maxTokens: 16000,
    system: [
        ['type' => 'text', 'text' => $longSystemPrompt, 'cacheControl' => ['type' => 'ephemeral', 'ttl' => '1h']],
    ],
    messages: [['role' => 'user', 'content' => 'Summarize the key points']],
);
```

To see whether later bursts hit the cache, read `$message->usage->cacheReadInputTokens`.